**Design system lookup in Claude Code artifacts**

Artifacts are the live, interactive pages that Claude Code publishes from a session to a private URL on claude.ai, on Pro, Max, Ultra, Team, and Enterprise plans. While building one, Claude first looks in your project for an existing design system, meaning the colors, typography, and spacing values your product reuses. That search comes before Claude picks a palette, typography, and layout of its own.